Results are already grouped correctly in one user message, but a seed-catalogue assistant on `claude-opus-5-6` still checks germination data for six varieties across several turns. Its system prompt says nothing about doing lookups together.

Claude 4 and later models make parallel tool calls (multiple tool calls in one response) by default when a request benefits, yet default prompting might not be sufficient. The remedy on the Claude Messages API is the stronger system prompt, which tells Claude to prioritize parallel calls and invoke tools simultaneously for independent operations:

```text
<use_parallel_tool_calls>
For maximum efficiency, whenever you perform multiple independent operations, invoke all relevant tools simultaneously rather than sequentially. Prioritize calling tools in parallel whenever possible. For example, when reading 3 files, run 3 tool calls in parallel to read all 3 files into context at the same time. When running multiple read-only commands like `ls` or `list_dir`, always run all of the commands in parallel. Err on the side of maximizing parallel tool calls rather than running too many tools sequentially.
</use_parallel_tool_calls>
```

It raises the likelihood of parallel calls.